# Troubleshooting: a command fails inside the Claude Code sandbox

The sandbox in Claude Code limits which files and sites the commands that Claude runs can reach. These entries apply to version 2.1.361 (January 6, 2027). Run `claude --version` to see which version is installed.

**Symptom: on macOS, `mv` or `rmdir` fails in a folder that commands may write to.**
Check whether the folder is also denied for reading. Release 2.1.361 changed the macOS sandbox so that three kinds of operation fail in a folder that is writable but denied for reading: `mv`, `rmdir`, and saves that work by renaming a file. Write access is not enough for them. Add the folder to `sandbox.filesystem.allowRead` to allow them.

**Symptom: a `claude -p` run could not reach a site, and it is unclear which one.**
Look in `permission_denials`. The same release changed `claude -p` to list there the sites that the sandbox blocked, so the blocked site can be read from the run instead of guessed.

**Symptom: you cannot tell how exposed your files are.**
Run `/sandbox` in a session. It was improved in 2.1.361 to say when files are open to commands, and to name the login files that commands are able to read.